The `allowed-tools` field is one of the frontmatter settings at the top of the commit-push-pr command, a Claude Code command file in the anthropics/claude-code repository. It lists six Bash command patterns on a single line, separated by commas:

```yaml
allowed-tools: Bash(git checkout --branch:*), Bash(git add:*), Bash(git status:*), Bash(git push:*), Bash(git commit:*), Bash(gh pr create:*)
```

Five of the patterns name `git` commands, and the last one names `gh pr create`, the command the file uses to create a pull request.